# Decision guide: shutdown flags for the Claude Code self-hosted runner

The runner executes Claude Code cloud sessions in a self-hosted environment (public beta, Team and Enterprise plans). Four flags govern how it stops, and all default to `0` or unset. The drain is the runner's shutdown of its sessions.

**Let work in progress finish: `--drain-wait-sec <n>`.** Once the drain starts, which is on `SIGTERM` unless you deferred it, the runner waits up to N seconds for each session's in-flight turn and background tasks before terminating the child. A just-finished background task counts as running until the follow-up turn that reads its result starts, for at most the `SELF_HOSTED_RUNNER_BG_RESULT_GRACE_MS` window. Raise your stop timeout too.

**Keep serving after the signal: `--defer-shutdown-max-min <n>`** (v2.1.238 or later). On the first `SIGTERM` or `SIGINT`, attached sessions keep being served instead of drained. N minutes later the runner releases whatever remains attached and exits. Raise the host's stop timeout first. `0` disables it.

**Wait for more work: `--drain-grace-sec <n>`.** This applies until a shutdown signal or the retire time, and it decides when the runner exits after its active sessions finish. `0` exits immediately. A positive value re-polls the locked owner's queue for that many seconds, at the cost of per-session container isolation. After a deferred first signal, the runner exits as soon as it holds no sessions, whatever the value.

**Label the exit: `--drain-marker-file <path>`** (v2.1.271 or later). Your host writes this file before `SIGTERM`. If it exists as the drain starts, the exit is reported to Anthropic as a host drain rather than a plain shutdown signal. Drain behavior, including the `--drain-wait-sec` hold, is unchanged. Choose a local path that sessions can't write to.